`ant auth logout --profile` followed by a profile's name does two things in Claude's `ant` CLI: the profile's tokens are revoked on the server, and its credential is deleted. This matters after organization administration, because activating another profile leaves the admin profile's credential on disk. Run the logout when your next admin session won't need that credential. The example assumes that you signed in under a profile called `admin`; substitute the name that you used.

```bash
ant auth logout --profile admin
```